**A Skill response that stops before the work is done**

Generating and processing a large dataset with an Agent Skill may span several calls to the Claude Messages API. In that case a response can return while the operation is still incomplete, because the API paused it. The remedy is a subsequent request that passes the response back as-is and supplies the response's container ID, the identifier of the code execution container. An application recognizes this situation by the stop reason `pause_turn`.